**Five anti-patterns that provoke ramp limit errors on the Claude Messages API**

A ramp limit restricts the growth of an organization's token usage on a model. It sits one step above the recent per-minute peak, never exceeds the rate limit, and never falls below a starting amount. These habits work against it.

**1. Releasing a whole cron job at the top of the hour.** Scheduled and bulk jobs should open at a low rate with evenly spaced requests. Work that suits the Message Batches API can go there, since ramp limits don't apply to that API.

**2. Hardcoding the step.** The step and the starting amount depend on the model and can change, so a constant copied from one incident can go stale. The error message usually reports the step along with the current ramp limit and the rate limit.

**3. Branching on the error type alone.** `rate_limit_error` is the type for both ramp limits and rate limits. On the Messages API, a ramp limit is identified by `error.details.error_code` holding `ramp_limit_exceeded`.

**4. Resuming at full speed once the wait ends.** Waiting at least the `retry-after` seconds is only the first part of recovery. Traffic should then settle at a level where requests succeed and grow by no more than one step each minute.

**5. Treating an old load test as lasting headroom.** The limit rises with successful usage, but it comes back down after a period of lower usage. A peak that is no longer recent doesn't support today's burst.